**`allowedEgressHosts` and the built-in browser in Claude Desktop 3P**

`allowedEgressHosts` is a host list in the Claude Desktop on third-party (3P) configuration. When it names specific hosts, it also restricts the built-in browser, including what pages load and send. With `builtinBrowserDefaultDomainPolicy` unset or set to `allow`, Claude can open only the listed sites.

The limit has gaps. A link, button, form, or script on an allowed page can still reach a blocked site, including one missing from `allowedEgressHosts`. Some connections that page scripts open aren't checked by Claude Desktop, so administrators should also enforce the limit at their firewall or proxy.

```json
{
  "builtinBrowserEnabled": true,
  "builtinBrowserDefaultDomainPolicy": "allow",
  "allowedEgressHosts": ["docs.example.com"]
}
```